The prerequisites for Zoom Realtime Media Streams (RTMS), as the zoom-rtms skill in the partner-built Zoom plugin of anthropics/knowledge-work-plugins lists them, begin with a runtime: Node.js 20.3.0+ (24 LTS recommended) for the JavaScript SDK, or Python 3.10+ for the Python SDK. They also include a Zoom General App for meetings and webinars, or a Video SDK App for Video SDK, with the RTMS feature enabled; a webhook endpoint for RTMS events; and a server to receive WebSocket streams. Access is requested by posting the use case in the Zoom Developer Forum.